**If a use case clearly suits an agent and is valuable, it gets a team right away under Anthropic's playbook, doesn't it?**

Not yet. Anthropic's forward deployed engineering (FDE) team says a use case can be agent-shaped and valuable but still not ready to build, so it must also pass a readiness checkpoint. That checkpoint looks at what the build will require and asks whether each of five items is in place or has a firm date: systems and environments, process knowledge, data access, people, and security and compliance. A dedicated team is assigned only after that condition is met for each item.